`versions.create` in the Anthropic Python SDK, called as `client.organization.plugins.versions.create`, sends an archive to the Claude Enterprise Plugins API as a new plugin version. The plugin ID comes first, `files` is a list holding the archive opened in `"rb"` mode, and `release_notes` is a string. It needs `write:plugins` and an organization-owned plugin in a `manual` marketplace.

```python
client = anthropic.Anthropic()

with open("dist/sales-toolkit.zip", "rb") as archive:
    version = client.organization.plugins.versions.create(
        "plugin_01Hq3vX8kZcN2mB7pR4tY9wL",
        files=[archive],
        release_notes="Adds the call-prep command.",
    )
```